Crop forecasts at a farm analytics company are written by Claude, and the whole stack is moving onto a cloud vendor's account. The infrastructure lead wonders whether she needs a different Terraform plugin for each vendor.

She doesn't. The Anthropic Terraform provider manages resources on a cloud platform instead of the Claude API when the `provider "anthropic"` block sets the `platform` argument. Three values select the three platforms:

* `"aws"` selects Claude Platform on AWS.
* `"google_cloud"` selects Claude Models on Google Cloud (Anthropic managed).
* `"bedrock"` selects Claude Managed Agents on Amazon Bedrock.

Each platform has its own required arguments alongside `platform`. If the company picks Google Cloud, the HCL block needs all three of these lines:

```hcl
provider "anthropic" {
  platform             = "google_cloud"
  google_cloud_project = "my-project-id"
  workspace_id         = "wrkspc_01AbCdEf23GhIj"
}
```

The Terraform Registry page for `anthropics/anthropic` lists every argument that the provider accepts.